saas-msa-review is the skill that `/commercial-legal:review`, in Anthropic's Commercial Counsel plugin, selects when a document title contains Subscription, SaaS, Cloud Services, Order Form with auto-renewal, or Software License with recurring fees. The routing table describes saas-msa-review as an overlay on vendor-agreement-review, the skill that handles titles such as Master Services Agreement and Statement of Work.